`forceLoginMethod` and `forceLoginGatewayUrl` are keys in Claude Code's managed settings that matter when Claude Desktop moves from a cloud provider to Claude Enterprise. In an organization that uses a Claude apps gateway, Code sessions in Claude Enterprise can go on using that gateway if `forceLoginMethod` is set to `"gateway"` or if `forceLoginGatewayUrl` is set. One further case has the same result: the computer has no Claude Code managed settings at all, and the user signed in to the Claude apps gateway in Claude Code.